**Why Managed Agents event-stream spans show UNSET**

An alert rule that treats any non-OK span status as a failure will misfire on Claude Managed Agents traces. Reading a session's events leaves a span marked UNSET each time, because the stream never finishes on its own and the client closing it counts as a cancellation. The span in question is the Claude SDK's `anthropic.sessions.events.stream`. Expect UNSET there as routine and build the alert on ERROR alone. A loop that reopens the stream for each turn produces several such spans, all UNSET. This OpenTelemetry support is beta, and its span names and attributes may shift between versions.